**Q: I'm new to the corporate-legal plugin's `/tabular-review` skill. After all the documents have been processed, why does Claude go back over the table instead of just handing it to me?**

That second look is Step 4, "Normalize," of the `/tabular-review` skill in Anthropic's claude-for-legal repository. The skill first fans out, sending one sub-agent to each document in parallel to fill in that document's row. Once those rows are back, Claude reads the whole table column by column. According to the skill, this pass catches the failure mode of every tabular review tool, which is the same clause being interpreted inconsistently across documents. Reading down a column rather than across a row puts every document's answer to one question side by side, where inconsistent readings can be spotted.